While reading logs from his team's Claude Code servers, Chidi finds a refused request with status 403:

```text
proxy refused: with no live session, this credential carries only its own calls
```

The message comes from the self-hosted Agent Proxy, on a Claude Code self-hosted runner behind it. He should first check whether the session has ended.

Next he looks at who sent the request. If the runner sent it and his team strips the `Authorization` header, the fix is to register the runner directly with Anthropic. To do that, he first reopens the runner's direct access to the Anthropic API, then starts it with `--no-agent-proxy-session-tokens` or sets `SELF_HOSTED_RUNNER_NO_AGENT_PROXY_SESSION_TOKENS` to `1`. While that access is open, sessions can reach the Anthropic API without the proxy.